Putting a user's video on the page with the Zoom Video SDK for Web is a two-step job: obtain a video element from the media stream, then append that element to a DOM container.

```javascript
const videoElement = await stream.attachVideo(userId, VideoQuality.Video_360P);
document.getElementById('video-container').appendChild(videoElement);
```

When video is not showing, the advice of the Zoom plugin's `video-sdk/web` skill for Claude is to avoid `renderVideo()`; the method that returns the element is `attachVideo()`.